Where do the shell commands actually run? A developer at a map-tile rendering company wants the agent's tools to execute inside the company's AWS account and has been searching the Python client for a call that creates an execution environment.

No such call exists for Claude Managed Agents on Amazon Bedrock (beta), because there is no environments API there. The sandbox, meaning the place where a session's tools run, is picked each time a session is created. The session's `environment_id` takes an Amazon Resource Name (ARN) that selects it.

For tools in your own AWS account, the value is the ARN of your Amazon Bedrock AgentCore Runtime, or the ARN of one of that runtime's endpoints. AgentCore Runtime gives each session its own container. Sessions are under `client.beta.sessions` on this client:

```python
from anthropic import AnthropicBedrock

client = AnthropicBedrock()
```